"What will this create in our account, and will it touch our network?" a cloud architect asks while reviewing a colleague's plan to deploy Claude apps gateway on AWS.

The plan uses the Terraform module in `examples/gateway/aws/terraform` of the anthropics/claude-code repository. It covers the same scope as the example's `setup.sh` script, which is §1–7 of the AWS walkthrough on the ECS track. In order, that means security groups, task and execution IAM roles, an ECR repository, RDS for PostgreSQL in private subnets, Secrets Manager secrets, and an ECS Fargate service behind an internal ALB (load balancer).

As for the network, the module creates none, unlike the GCP example. The VPC and private subnets are walkthrough prerequisites, so the architect's team supplies existing ones through the variables `vpc_id` and `private_subnet_ids`.